"Active (legacy)" is the lifecycle status that Claude Platform assigns to Claude Haiku 4.5. The label carries two messages at once. The model, which came out on October 15, 2025, can still be used, yet it no longer holds the position of current Haiku model. That position belongs to Claude Haiku 5.5, and Anthropic suggests that developers who rely on Claude Haiku 4.5 consider a migration to it. A migration guide covers what changes in a move from Claude Haiku 4.5 to Claude Haiku 5.5.